A principal reviewing a buyout has seen what happens when an error in the opening funding table turns up only after the returns are finished, and wants to check the work along the way. The lbo-model skill in Anthropic's anthropics/financial-services repository builds that into how Claude completes an LBO (Leveraged Buyout) template. Claude is to work section by section: complete one section fully, show the user what was built, run that section's verification checks, and get confirmation before moving to the next.

The skill tells Claude not to build the entire model end-to-end and present it afterwards. Its reason is that later sections depend on earlier ones, so a mistake in Sources & Uses caught after the returns are already built means rework everywhere.